**Q: Am I right that the applying-brand-guidelines skill in claude-cookbooks includes a final review, and that it goes beyond checking colors?**

You are right on both points. Under its Quality Standards, the example skill has Claude check six things before finalizing a document. The logo must be properly placed and sized. All colors must match the brand palette exactly. Fonts must be consistent throughout. The text must have no typos or grammatical errors. Data must be accurately presented. A professional tone must be maintained. The first three checks concern appearance, while the last three concern the language and the data. The palette in question belongs to Acme Corporation, the made-up company that the skill uses as its sample brand.